The search-strategy skill in Anthropic's enterprise-search plugin tells Claude to generate multiple query variants when a topic might be referred to in different ways. The instruction belongs to the step where sub-queries are written for each connected source. In the skill's example, a request about "Kubernetes setup" is expanded into four separate queries:

```
User: "Kubernetes setup"
Queries: "Kubernetes", "k8s", "cluster", "container orchestration"
```